The numbers 1, 2, 4, 8, 16 and 32 select what a Zoom RTMS integration receives. In order, they stand for PCM audio samples on the `audio` event, H.264 encoded frames on `video`, screen sharing on `sharescreen`, real-time speech-to-text on `transcript`, in-meeting chat messages on `chat`, and finally every media type with all events. Several can be requested together by joining them with bitwise OR. The Zoom plugin for Claude lists these values as the RTMS media type bitmask in its media-types reference.